The 400 `invalid_request_error` whose message contains `` `tool_result` blocks must come before other content `` enforces an ordering rule for async tools in the Claude Messages API. It concerns late results, which are `tool_result` blocks sent for a call that was first answered with `status: "running"`. The rule puts results first and everything else after them. This `user` message obeys it:

```json
{
  "role": "user",
  "content": [
    {"type": "tool_result", "tool_use_id": "toolu_export_1", "status": "completed", "content": "Export finished: 3 files."},
    {"type": "text", "text": "List the file names."}
  ]
}
```